On a busy reporting morning, a research associate is planning her day and wants to know how long the first stretch of an earnings update should take and what it covers.

The workflow in the earnings-analysis skill, from the earnings-reviewer plugin in Anthropic's anthropics/financial-services repository, names that first stretch Phase 1: Earnings Data Collection and estimates it at 30-60 minutes. Its Step 1 is "Identify the Latest Earnings Period."

Step 1 has four parts. Claude is told to search for the latest earnings release, then to understand the company's fiscal calendar so that the quarter is read correctly. Next comes a mandatory verification that the latest data was actually obtained, and finally the handling of naming variations, since companies label quarters and title their releases differently. Gathering materials such as the press release follows in Step 2, after the latest quarter is confirmed.